Ports are written in one list and omitted in another when you prepare a self-hosted Claude Managed Agents server for beta workload authorization grants. An allowed host needs them, as in `login.example.com:443`, because a bare name in `mcp.allowed_hostnames` opens all ports. A new private host, provided its DNS records are under your control, additionally goes by name alone in `mcp.private_hostnames`. File edits can also be overridden by a variable that is set, empty or not, so update it as well: `CMA_MCP__ALLOWED_HOSTNAMES`.